Priya, an accountant, plans her strength workouts at her desk on a Mac but does them in the garage with only her iPhone in hand. Her workaround has been to email each plan to herself.

She can drop the email step. The "Read and Write Apple Notes" desktop extension runs in the Claude desktop app on a Mac, where Claude reads and writes the Apple Notes app on that computer. When Apple Notes is syncing over iCloud, a note that Claude writes on the Mac shows up on the iPhone too.

So Priya connects the extension in Settings > Connectors > Browse connectors > Desktop extensions, makes sure that her Notes are syncing over iCloud, and asks Claude on the Mac to save the routine. The note's appearance on her phone depends on that iCloud sync being in place.